Offensive cyberattacks fall in a different category from material reported to NCMEC under 18 U.S.C. § 2258A, although either may lead Anthropic to preserve specific records under its own encryption. The NCMEC material is an example of records that Anthropic must retain by law. Cyberattacks belong with CBRNE weapons development and imminent threats of violence as examples of exigent risk of serious harm. Both categories are among the three narrow cases of limited preservation outside a customer-managed encryption key (CMEK).